The "sender email" column in a brewery's review sheet is blank for every flagged message from its recipe-scaling assistant, and the developer suspects a parsing bug.

On Claude Platform, the blanks can be correct. Message reads from the beta Safety Cases API, part of the Compliance API, name the sender in `actor`. A flagged message sent with a personal key or a user's sign-in gets a `user_actor` with the account's `user_id` and `email_address`:

```json
"actor": {
  "type": "user_actor",
  "user_id": "user_01JkWm4Rt7YpXc2NvBq9sZdH",
  "email_address": "user@example.com"
}
```

In an organization with no parent organization, like the brewery's, `email_address` is always `null`. It can be `null` in other organizations too. The sheet should record `user_id` and treat the email as optional. Either field identifies the account, not the person who wrote the prompt.